Which setting should a market-research agent start from? A consultancy's agent, built on Claude Opus 4.7, runs web searches, reads the results, queries an internal archive of past reports, and repeats until it has a picture of a client's competitors.

The setting to choose is effort, which controls how many tokens Claude spends on a response. For Claude Opus 4.7, `xhigh` is the recommended starting point for coding, agentic work and exploratory tasks, including repeated tool calling, detailed web search and knowledge-base search. The API default is `high`, so `xhigh` has to be set explicitly in `output_config`. Expect meaningfully higher token usage than at `high`, and pair `xhigh` with a large `max_tokens`.

In the Python SDK, add this argument to `client.messages.create` alongside `model="claude-opus-4-7"`:

```python
output_config={"effort": "xhigh"}
```